**Q: What happens in a scripted `claude -p` run if the response gets cut off halfway? Nobody is there to type "continue".**

Claude Code continues on its own in one case. In a non-interactive session, which includes `-p` runs, Agent SDK runs and cloud sessions, a cut-off response in the main conversation that contains text but no tool calls doesn't end the turn. The turn continues from the partial output, and `The response above may be incomplete.` appears for such a response only once Claude Code has used up those continuations. Before v2.1.246, a non-interactive turn ended with the notice on the first cut-off. If you do get the notice, resume the session once the connection is stable and send `continue`.